While testing a cosmetics shop's assistant, a QA engineer asks whether the model ever handles the payment link, since a link it had to copy could come out altered. He also wants to know how the chat learns that payment went through.

With Claude Commerce Agents, from Anthropic's anthropics/commerce-agents repository, the URL never passes through the model. The business implements `checkout_handoff`, which returns the checkout URL for a cart or one entry per seller. The executor adds that return value to the checkout card's payload after the model's call to the `checkout` tool. In the repository's examples, the cards link only `https` URLs. Payment happens outside the conversation, so when it completes an app event should be queued on the session to let the next turn know.